Knowing where a table lives and how fresh its data is starts with a few recorded fields. A domain reference file in Anthropic's Data Analyst plugin notes each table's location as `project.dataset.table` or `schema.table`, describes what it contains and when to use it, and names its primary key. It also states whether updates are daily, hourly or real-time, with the lag, plus the partition column if applicable. These fields head each entry under Key Tables in the data-context-extractor skill's Domain Reference File Template.